Grouping a Zoom meeting's recording files together in Amazon S3 is a matter of how the object key is named. Each key starts with `recordings/`, continues with the meeting UUID, and ends with a file name made from the lowercased file type, a dot and the file extension. The template that produces it is:

```javascript
`recordings/${meetingUuid}/${file.file_type.toLowerCase()}.${file.file_extension}`
```

It appears in the `archiveToS3` function of the Zoom plugin's Recording & Transcription guide, in anthropics/knowledge-work-plugins.